**The server half of the egress gateway is upgraded and running. What do the sandboxes need before they route through it? (Self-hosted Claude Managed Agents, Kubernetes.)**

The sandbox half lives in `cma-values.yaml`. Switch `egress.mode` to `gateway` and add a `gateway` block that tells sandboxes about `cma-egress`, the proxy between them and the internet:

```yaml
egress:
  mode: gateway
  gateway:
    serviceIP: 34.118.224.53
    serverService: cma-server
    serverEgressService: cma-server-egress
    apiServerCIDRs:
      - 203.0.113.10/32
```

`serviceIP` is the IPv4 address from the cluster's Service range that you picked for the gateway. The two Service names shown are those of a new install, so confirm yours with `kubectl -n cma-server get svc`. `apiServerCIDRs` holds the cluster's API endpoint. Leave any other `egress` values already in the file in place.